**Must I abandon the Java SDK and write raw HTTP whenever I need a query parameter that the builder has no method for?**

You can stay in the Anthropic Java SDK. The builder of a params class such as `MessageCreateParams` has three methods for undocumented parameters, covering headers, query parameters and body properties:

```java
MessageCreateParams params = MessageCreateParams.builder()
    .maxTokens(1024L)
    .addUserMessage("Hello, Claude")
    .model(Model.CLAUDE_OPUS_5_6)
    .putAdditionalHeader("Secret-Header", "42")
    .putAdditionalQueryParam("secret_query_param", "42")
    .putAdditionalBodyProperty("secretProperty", JsonValue.from("42"))
    .build();
```

The body method takes a `JsonValue` (from `com.anthropic.core`), the SDK's class for a JSON value.

For security reasons, give these methods trusted input data only. A value passed to a `putAdditional` method can replace one that the client sets, a header for example. If the same name was already set on the builder, the SDK can send both values.